**When the Claude Code CLI can't reach a JetBrains IDE over loopback**

A remote-IDE setup, or WSL2 with its default NAT networking, can leave the Claude Code CLI unable to reach the JetBrains plugin's `ide` MCP server on `127.0.0.1`. One setting opens the server's port to the local network for these cases. The cost is that the auth token and session traffic cross the network in cleartext. With it off, the server stays on `127.0.0.1`, unreachable from other hosts. It is **Accept connections from all network interfaces**, found in **Settings → Tools → Claude Code [Beta] → Networking (Advanced)**.